**I planned to have my agent put a paragraph-long summary in each workflow phase's description and show it in our UI. Will it come through whole?**

It will only if it fits in 256 characters. In Claude Managed Agents (beta), a workflow run is the execution of a program the agent writes to run many agents, and a phase is a stage of that run, such as "Read the contracts". The server shortens a `description` to 256 characters and a `name` to 64 characters. Both lengths apply to the run itself as well as to its phases. In the C# and Go SDKs, the fields are `Description` and `Name`. Ask the agent for short text with the distinguishing words first, because longer values reach you shortened.